**How to run an MCP group meeting under SEP-2149**

The Model Context Protocol (MCP) community organizes collaboration into Working Groups (WGs), which produce deliverables, and Interest Groups (IGs), which host discussion. SEP-2149, the MCP Group Governance and Charter Template, is a process SEP (Specification Enhancement Proposal) created 2025-01-15. It has Final status and is kept as a record of the design as accepted, so later changes are not reflected in it. These steps follow its meeting rules.

1. **Pick a rhythm.** The group's Leads decide how often to meet, in what format and for how long, guided by what the group currently needs and its lifecycle stage. No cadence is mandated. Weekly meetings may suit a WG close to a specification release, and an IG still exploring its topic may meet monthly or work mostly asynchronously.
2. **Announce the meeting.** List it on meet.modelcontextprotocol.io at least 7 days ahead. It must be open to all community participants, which rules out closed sessions and meetings internal to one organization. Both rules hold for any format or frequency.
3. **Publish the agenda.** The agenda must be publicly available. It, or a link to it, should go into a GitHub Discussion in the Meeting Notes category of the modelcontextprotocol repository.
4. **Share the work.** Leads should actively bring in WG Members (sustained contributors with demonstrated expertise) and Participants (active contributors to discussions). Preparing the agenda, taking notes and facilitating discussion are all duties they can take on.
5. **Post the notes.** Notes are due within 48 hours, and they belong in the same discussion that holds the agenda.